**Finding sample instructions to send the agent**

A backend developer is connecting his firm's workflow engine to an agent that builds DCF, LBO, 3-statement and comps models. He would rather see what an instruction to it looks like than guess.

For the Model Builder managed-agent template in Anthropic's anthropics/financial-services repository, the place to look is `steering-examples.json`. That file holds the template's example steering events. The Model Builder README does not list events itself; under "Steering events" it refers readers to the file.

This is a convention across the repository: every managed-agent template ships with a `steering-examples.json`. As an illustration of what a steering event looks like, the one listed for the `earnings-reviewer` template is `Process earnings: <ticker> <period>`. For Model Builder's own wording, he opens its `steering-examples.json`.